An access token from `gcloud auth application-default print-access-token` authorizes a user profile lookup when you reach Claude through Google Cloud. The token goes in the `Authorization` header, while the project and the profile ID (`uprof_...`) go in the URL:

```bash
curl https://claude.googleapis.com/v1/projects/$ANTHROPIC_GOOGLE_CLOUD_PROJECT/locations/global/claudeOrganization/invoke/v1/user_profiles/$USER_PROFILE_ID \
    -H 'anthropic-version: 2026-10-21' \
    -H "Authorization: Bearer $(gcloud auth application-default print-access-token)"
```

This command is the Google Cloud (Anthropic managed) form of the Claude API's Get User Profile call.